# Why SEP-1686 Left Tasks Out of Capability Negotiation

SEP-1686 is a Model Context Protocol (MCP) proposal created on 2025-10-20. It introduced the task, a primitive that augments a request such as a tool call so that a client can check its state and fetch its result later by task ID. The SEP has Final status and is kept as a historical record of the experimental tasks feature in the `2025-11-25` specification. Later protocol changes are not reflected in it, and the current specification holds the authoritative requirements. The draft specification moves tasks into the `io.modelcontextprotocol/tasks` extension (SEP-2663).

Tools, resources and prompts are subject to capability negotiation in MCP. SEP-1686 made tasks an exception, with two aims: graceful degradation and per-request flexibility.

Graceful degradation came from the way an unsupporting server was expected to behave. When a task-augmented request arrived for a request type on which the server had no task support, the server ignored the task metadata and answered through the ordinary request/response flow.

Per-request flexibility came from how uneven support can be. One server might offer tasks for some request types and not for others, and its support might shift at runtime with load or resource availability. The authors judged that granular declarations for each request type would significantly complicate the protocol without a substantial gain.

An earlier version of the proposal, #1391, showed the cost of the other path. It limited async execution to tools and needed more complex capability negotiation and version handling. Servers would have filtered their tool lists according to each client's capabilities, and SDKs would have managed one invocation pattern for synchronous tools and another for asynchronous ones.